**A miscounted photo of marbles and its cause**

Thirteen was the count Claude reported for a picture that actually held 12 marbles, in an example from the Claude Academy course "Claude with Amazon Bedrock". The correct figure of 12 came once the request walked Claude through the counting step by step. The difference between the two attempts lay in how much structure the prompt provided. This is why the course describes simple prompts as a trap to avoid when working with images and Claude's vision capabilities.